Yuki is a security engineer whose team writes its own scanning setup for source code. A colleague mentioned that the Mend integration for Claude has something related, and she wants to know exactly which tools exist before reading further.

The Tools list on the Claude marketplace listing for Mend AppSec MCP, the integration that brings Mend.io application security intelligence into Claude, includes five custom SAST protocol tools. They share one prefix and differ in their final word:

```
mend-custom-sast-protocol-guide
mend-custom-sast-protocol-validate
mend-custom-sast-protocol-upload
mend-custom-sast-protocol-download
mend-custom-sast-protocol-approve
```

The endings are guide, validate, upload, download and approve. Yuki can find them in the listing alongside the MCP's other tools, such as `mend-findings` and `mend-cli`. The listing shows these five by name only, so she records the names exactly as written.